**Marking conversations for removal in Recents**

A user who has opened Recents in the Claude app (by hovering over the left side of the window and choosing "View all") needs a way to say which chats belong in a bulk deletion. The method is to place the pointer on a conversation, which causes a checkable control to appear for it. Ticking this selection box picks the conversation for deletion along with any others that are checked.